**Q: Can the self-hosted Agent Proxy mask a header or query value from Anthropic's checks? Any side effects?**

It can. Claude Code's self-hosted Agent Proxy has two environment variables for this, neither with a default. `SELF_HOSTED_AGENT_PROXY_REDACT_HEADERS` names headers, and `SELF_HOSTED_AGENT_PROXY_REDACT_QUERY_KEYS` names query parameters. For anything you list, Anthropic's checks get the text `redacted-by-agent-proxy` in place of the real value. Query parameter redaction works on a best-effort basis.

```bash
export SELF_HOSTED_AGENT_PROXY_REDACT_HEADERS=X-Example-Token
export SELF_HOSTED_AGENT_PROXY_REDACT_QUERY_KEYS=token
```

The side effect falls on blocking rules. A rule that blocks requests by comparing a redacted value stops matching, because the check now sees the placeholder. Look for rules that depend on a header or parameter before you redact it.